URL mode elicitation, introduced in Model Context Protocol (MCP) proposal SEP-1036 (created 2025-07-22), lets a server send the user to a trusted URL in the browser for sensitive work. It addresses cases that form mode elicitation, the in-band request for structured data, cannot handle. The proposal's examples are gathering sensitive credentials, performing OAuth flows for external (third-party) authorization, and handling payments. In each case the sensitive data is not exposed to the MCP client. SEP-1036 is Final and kept as a historical record, with the current specification holding the authoritative rules.